**I assumed an agent built visually in the Claude Console could only chat, and that giving it tools meant switching to the API. Is that right?**

That assumption is wrong: tools are configured in the visual builder itself. The Claude Console agent builder for Claude Managed Agents (beta) has a Tools field, and it extends the agent's capabilities in two ways. One is the pre-built agent toolset, a ready-made set of tools. The other is MCP tools, which go with the remote MCP servers that the builder lets you add by URL. After you choose tools, you can start a test session in Console's inline session runner to see whether your selection produces the behavior that you expect, all before writing code.